`ToolError`, from `anthropic.tools`, is what a computer toolset driver raises for input values it should not act on. The Anthropic Python SDK checks the types in a tool's `input` and leaves the values unchecked. Raise it for a coordinate outside the display, without clamping, and for a `duration`, `repeat` or `scroll_amount` your backend should not honor. In this method of a `BetaAbstractComputerToolset20260801` subclass (beta), `on_display` is a helper you write on your own backend.

```py
from anthropic.tools import ToolError

def left_click(self, context, input) -> None:
    if not self.backend.on_display(input.coordinate):
        raise ToolError("Coordinate is outside the display.")
    self.backend.click(input.coordinate, input.text)
```